The `wait_20261101` tool, known as the wait tool, is a client tool that Anthropic provides as part of async tools in the Claude API, and it needs no beta header. Its support for optional tool definition properties is the narrowest kind: `cache_control` is allowed, and nothing else from the set is. Adding `strict`, `defer_loading`, `allowed_callers`, `input_examples` or `eager_input_streaming` to it makes the API return a 400 error. The one optional property it permits looks like this:

```json
"cache_control": { "type": "ephemeral" }
```